Claude Console workloads have limited visibility in Anthropic's Compliance API, and so do Claude API workloads authenticated with an API key. Both expose administrative and resource events through the Activity Feed, the log of who did what and when. Neither exposes prompt text or model responses through the Compliance API, with a single exception: a flagged message that the Safety Cases API returns.